**A `401` without `WWW-Authenticate` from a C# MCP server using introspection**

If a C# Model Context Protocol (MCP) server sends a `401` with no `WWW-Authenticate` header, or sends `401` when introspection itself failed, both match the default behavior of Duende's `AddOAuth2Introspection` handler. It offers neither `OnChallenge` nor `OnForbidden`, so the `401` and `403` challenges need another home, such as an `IAuthorizationMiddlewareResultHandler`. It also treats an introspection failure like an inactive token. To give the client a `500` for such failures, read `context.Error` inside `OnAuthenticationFailed` and throw in every case except an inactive token.